**I approved the amount in the Link app, so I assumed the order was guaranteed. Why didn't Claude Duet's purchase go through?**

Your approval doesn't guarantee that checkout succeeds. A business may decline or block checkout even after you approve the Spend Request, the purchase approval you give in Link, Stripe's digital wallet. Some sites can also block Claude Duet from paying, and when that happens you may need to finish the purchase yourself. The final charge is completed only if the merchant completes the purchase, although a failed purchase may temporarily appear as pending on your selected funding method. These are current limitations of Link in Claude Duet, a research preview for Pro and Max plans in the US with a US payment method.